**How do I turn off client-side schema checking for one Claude tool in Java?**

Add `JsonSchemaLocalValidation.NO`, imported from `com.anthropic.core`, as the second argument to `addTool()`. The Anthropic Java SDK normally inspects the JSON schema it derives from a tool class and throws `IllegalArgumentException` on anything its check disallows. With this argument, that step is skipped for the tool in question and validation falls to the Claude API.

```java
import com.anthropic.core.JsonSchemaLocalValidation;
import com.anthropic.models.beta.messages.MessageCreateParams;
import com.anthropic.models.messages.Model;

MessageCreateParams.Builder createParamsBuilder = MessageCreateParams.builder()
    .model(Model.CLAUDE_OPUS_5_6)
    .maxTokens(2048)
    .addTool(GetWeather.class, JsonSchemaLocalValidation.NO)
    .addUserMessage("What's the temperature in New York?");
```

`GetWeather` stands for your tool class, and the builder is the beta one. The option applies per tool, so other classes added without it are still checked locally.